**Briefing: the Snowflake MCP server in the Claude marketplace**

The Claude marketplace on claude.com carries a listing titled "Snowflake", found at claude.com/marketplace/plugins/snowflake. It presents the Snowflake MCP server, where MCP stands for Model Context Protocol. The listing's one-line summary reads "Retrieve both structured and unstructured data", and an "Add to Claude" link on the page adds the server to Claude.

*What it retrieves.* The data comes from the user's own Snowflake account. The listing covers two kinds of data, structured and unstructured, and says that the server retrieves both "securely and easily". Those two words are the listing's own description of the product.

*How users ask for data.* The Snowflake MCP server lets people execute SQL queries, the standard way of querying a database, by writing in natural language. The listing presents this as a way of widening access: in its words, the feature makes "analytics accessible to all including business users."

*What it supports for teams.* The server also supports Cortex Agents. According to the listing, this support "empowers teams to unlock deep insights from their data."

The listing mentions two audiences. Business users appear in its claim about natural-language SQL, and teams appear in its claim about Cortex Agents.